Extra high (xhigh) and Max are the Claude effort levels meant for the hardest tasks, with effort being the setting for how much thinking goes into a response. On Claude Opus 4.7 or newer, Extra high is the one to try first for complex coding and agentic tasks. Max suits the most difficult, correctness-critical work, and responses at that level take longer. Under any setting, a clear and specific prompt helps Claude use its effort and thinking time effectively.